**`chat:externalEditor` in Claude Code's agent view**

`chat:externalEditor` is the `Chat` context action that opens an external editor in Claude Code, and agent view (`claude agents`) follows it for the dispatch input. The `Agents` context has no editor action of its own, so the shortcut there is whatever `chat:externalEditor` is bound to, Ctrl+G by default. One limit applies: agent view fires bindings on single keystrokes, so the Ctrl+X Ctrl+E chord bound to the same action doesn't open the editor there.